Dispatchers at a tow-truck company ask Claude for driver locations, and one afternoon every lookup starts failing. Nobody deployed anything, but an Owner had just revoked an entry that looked unused on the page of the company's MCP tunnel in Claude Enterprise.

The timing fits how revocation works. Revoking a certificate authority (CA) takes effect at once, and requests fail immediately on any install of the tunnel stack that still uses that CA. The failures continue until an Owner adds the CA again or the team replaces the CA on the affected install.

To avoid a repeat, print each install's CA fingerprint before asking an Owner or Primary Owner to revoke anything, and compare it with the entries under **Certificates** on the tunnel's page. On a release before 3.0.0, the fingerprint comes from the Anthropic account team, and no certificate should be revoked until then.